No compaction was the most expensive of four settings in Anthropic's October 21, 2026 test on Claude Haiku 5.5. Compaction at a token threshold summarizes a Messages API conversation when its prompt reaches a trigger. Without it, a 45-request session cost $0.729 USD. With it, the same kind of session cost $0.272 USD at the default trigger of 150,000 tokens, $0.082 USD at 90,000 and $0.075 USD at 50,000. The conversation text was filler, so the summaries were short, between 184 and 640 output tokens.